An identity provider may have a redirect URI on file that is written with `localhost`. That is the only case in which an administrator of Claude Desktop on 3P should make an MCP server's OAuth callback use `localhost`. The other accepted value is `127.0.0.1`. For a `managedMcpServers` entry that uses Bring your own client, meaning the organization supplies its own OAuth client, the setting that makes this choice is `oauth.callbackHost`.